An engineer at a construction-management SaaS company is writing a small client to check that Anthropic's access records stay unaltered, and wants to know which calls to wrap.

The Access Transparency transparency log (beta) is a Merkle tree of events exposed through six read-only Compliance API endpoints under `https://api.anthropic.com/v1/compliance/transparency_log/`:

- `GET /checkpoint` returns the latest signed checkpoint, a statement committing to all entries.
- `GET /keys` returns the verifier key set, the public keys that sign checkpoints.
- `GET /inclusion` returns a proof that one event is in the log.
- `GET /consistency` returns a proof from a checkpoint you hold to the latest one.
- `GET /tile/{level}/{index}` returns a tile of Merkle hashes.
- `GET /tile/entries/{index}` returns an entry bundle of leaf bytes, the serialized events.

Note that the two tile paths differ: the one with `{level}` serves hashes, while the one with `entries` serves event data.